The one-line headline is the chat report for a finished round of the `/claude-api hillclimb` loop, which improves a Claude-powered app against a fixed eval. It has three elements: the variant, the movement of the test score, and the change made. The form is:

```
v3 test 0.71 -> 0.74, change: <one line>
```

In this sample, variant v3 moved the test score from 0.71 to 0.74, and `<one line>` stands for a brief description of the change.